**Worked example: from "workspaces are off" to the intake**

Consider a solo lawyer with several clients whose `employment-legal` plugin, from Anthropic's claude-for-legal repository, is configured as an in-house practice. She tries to open a matter workspace, a folder that keeps one engagement's context apart from the rest, by running `/employment-legal:matter-workspace new` followed by a slug, the matter's short name.

Her practice-level CLAUDE.md shows `Enabled` as `✗` under `## Matter workspaces`. Off is the default, since in-house users run at practice level only. The matter-workspace skill therefore does not run, and it tells Claude to treat this as an expected state and not as an error. The message Claude is given begins: "Matter workspaces are off — you're configured as an in-house practice with one client, so the plugin works from practice-level context automatically." It goes on to suggest re-running `/employment-legal:cold-start-interview --redo` and selecting a private-practice setting if she works across multiple clients.

She re-runs the interview and chooses private practice, which turns workspaces on. Editing the `## Matter workspaces` section directly would have been the other route.

On her second attempt the intake interview starts. It asks for the client (the represented party, or an internal business unit for in-house users), one or more counterparties, the matter type, the confidentiality level, key facts in 2–5 sentences on the subject, stakeholders and stakes, any overrides to the practice playbook specific to this matter, and the slugs of related matters.

For matter type, the employment-legal categories are hire, termination, investigation, leave, accommodation, classification, country expansion, policy project and other. Her engagement concerns an employee's dismissal, so she selects termination.